Capping what each individual person spends in a month is not an option in a project or team workspace that you create on Claude Platform, nor in the organization's default workspace. One workspace does offer it: the one that members join automatically by signing in to Claude Code with a Claude Console account. Known as the Claude Code workspace, it alone supports per-user monthly spend limits.